**Q: Our plugin's hooks/scripts folder has become a pile of shell files. Some check credentials, some lint, some send notifications. Is there a recommended way to tidy that up?**

Group them by function. The plugin-structure skill (plugin-dev plugin) names this purpose-based organization: a Claude Code plugin keeps one `hooks.json`, while the scripts beneath `hooks/scripts/` move into subdirectories named for their job. In the skill's example, `security/` holds `validate-paths.sh`, `check-credentials.sh` and `scan-malware.sh`; `quality/` holds `lint-code.sh`, `check-tests.sh` and `verify-docs.sh`; and `workflow/` holds `notify-team.sh` and `update-status.sh`. The skill recommends the pattern when there are many hook scripts, clear functional boundaries, or team specialization. Your credential, lint and notification scripts map onto those three folders.